# Decision record: serving an appliance manual to Claude through a tool

**Context.** Our repair-help assistant on the Claude API includes a long appliance manual in every request. Users wait for the first words of each answer, so we want Claude to read less.

**Options.** Input can be reduced along three routes. We could trim, by cutting unused prompt text, sizing images to the task or using context editing to clear old turns. We could defer, using tool search for tool definitions or skills for instructions. We could also make access efficient, through tools that return only what is needed or code execution over files. The manual is neither unused text nor a set of instructions for the model, and it is not tabular, so a retrieval tool fits best.

**Decision.** Add a tool that returns the page or the fields a question calls for. The rest of the manual stays outside Claude's context.

**Risks.** All three routes can add a call or add tokens elsewhere. Here the specific danger is that Claude spends turns fetching pages it used to read inline, which could cancel the gain. The eval, our test on real repair questions, will check for this before we commit.

**Expected gain.** We record a direction only, which is less uncached input per call. The number of seconds depends on the model, the workload, traffic load, time of day and the network, so the figure will come from measurement.

**Rollout.** The change adds an entry to `tools` and removes the manual from `system`. Edits to those two fields belong between conversations, so open conversations keep the inline manual and new ones start with the tool.